Global analyst research, market analysis, and key investment data are among the AI-ready capabilities in a library that one Claude marketplace listing calls growing. The stated purpose of access to that library is to make it simple to power AI apps and tools with content from Morningstar, which the listing describes as trusted. The product making these claims is the Morningstar connector.